A store planner adjusted the query behind a "net sales" chart and saved it, and his version doesn't show the badge that marks an approved number. A teammate on the data team edited the same kind of query last week, and her change became the official one.

The difference is permission. In Claude Data, certified queries (beta) are the official queries that a data team has approved, and charts built on them carry a badge. For a user with permission to certify, publishing changes updates the certified query. A user without that permission can still save changes, but that version won't have the certified badge. Certified queries are on by default on Team plans and off by default on Enterprise plans.